Two situations leave Inference hooks enforcement stopped until someone in the Claude Enterprise organization turns **Enforce verdicts** on by hand. In the first, the circuit breaker tripped on AI security server failures and a setting was then changed; a signing secret rotation counts as such a change. In the second, there was no trip and an administrator simply turned **Enforce verdicts** off. Neither case is covered by automatic recovery, which applies only to trips and runs only while every setting is unchanged since the trip.